**Decision guide: which Claude product fits a government agency's data?**

FedRAMP is a certification for cloud services, and Anthropic's products differ in whether they carry it. Claude for Government is Anthropic's FedRAMP High offering. Claude Enterprise is currently not FedRAMP authorized. The questions below follow Anthropic's guidance for public sector buyers.

**1. Is FedRAMP compliance required?**
If so, there are two routes. The customer must either use Claude for Government or reach Claude models through a FedRAMP-authorized cloud service provider, meaning Amazon Bedrock in AWS GovCloud or Google Cloud Vertex AI with Assured Workloads.

**2. Is the data Controlled Unclassified Information (CUI)?**
Anthropic says most CUI can be processed in a FedRAMP High environment through Claude for Government, Bedrock, or Vertex AI. The statement covers most CUI, not all of it.

**3. Does the agency hold criminal justice information (CJIS), federal tax information (IRS Publication 1075), or similarly restricted data?**
Since Claude Enterprise lacks FedRAMP authorization, agencies in this position typically choose Claude for Government, Claude on Amazon Bedrock in AWS GovCloud, or Claude on Vertex AI with Assured Workloads. They run it inside an environment that their own security team has approved.

**4. Would buying through AWS Marketplace meet a FedRAMP requirement?**
No. AWS Marketplace carries Claude Enterprise and Claude Platform on AWS, which is the Claude API with AWS billing. Neither product is FedRAMP authorized, and a product's authorization stays the same when it is purchased through AWS Marketplace. A buyer who answered yes to the first question still needs one of the two routes named there.